**Annotated request: reading a CreateDeployment body field by field**

Below is a complete request for a recurring job in Claude Managed Agents, which is in beta under the header `anthropic-beta: managed-agents-2026-04-01`. It creates a *deployment*, a resource that starts sessions on a schedule.

```json
{
  "name": "Weekly compliance scan",
  "agent": "agent_abc123",
  "environment_id": "env_abc123",
  "async_tools": { "type": "enabled" },
  "initial_events": [
    { "type": "user.message", "content": [{ "type": "text", "text": "Run the weekly compliance scan." }] }
  ],
  "schedule": {
    "type": "cron",
    "expression": "0 20 * * 5",
    "timezone": "America/New_York"
  }
}
```

- **`agent` and `environment_id`.** These two are the required fields. They say which agent runs and in which environment.
- **`name`.** Here the label is "Weekly compliance scan".
- **`async_tools`.** The example sets it to `{ "type": "enabled" }`.
- **`initial_events`.** One `user.message` holds the instruction for the job.
- **`schedule`.** A cron expression paired with a time zone determines when sessions fire.

**What the example omits.** Optional session settings are supported here exactly as they are on CreateSession. A GitHub repository could go under `resources`, and vault credentials under `vault_ids`. A `budget`, the hard cap on list-priced spend, is also allowed and is copied onto every session the deployment fires.

**What comes back.** The response adds information that the request does not contain. `schedule.upcoming_runs_at` lists the next fire times, which makes it a direct check that the expression and time zone mean what the author intended. The response also includes `status` and `paused_reason`.